**Hi! Our Go app reads fields like the Skill's `display_title` through the SDK's typed structs, and the rewrite is planned for next quarter. Can we upgrade the SDK in the meantime?**

Stay below Go SDK 1.68.0 until the rewrite is done. Earlier Anthropic SDK releases are the ones typed to the `skills-2025-10-02` beta response shapes of the Skills API. From 1.68.0, `client.Beta.Skills` stops sending that header and returns the same shapes as `client.Skills`, where the label is `display_name`.

Other languages have their own boundary: Java 2.59.0, Python 1.2.0, TypeScript 0.122.0, PHP 0.45.0, Ruby 1.67.0, and C# 12.44.0. Waiting is a supported choice, because migrating is optional and requests that send the beta header keep working with the beta shapes.